A Windows developer working in VS Code notices two things after updating Claude Code. A program in his integrated terminal no longer reacts to Alt+Y, and a short command he typed to adjust how hard Claude works opened a picker for models.

Both come from the VS Code extension in Claude Code 2.1.339 (December 7, 2026). The shortcut that focuses Claude was changed to work from the terminal too. As a result, programs in the terminal on Windows no longer receive Alt+Y, so he shouldn't count on that key reaching his program there.

The command he typed was this one, with no level after it:

```
/effort
```

The release changed `/effort` without a level to open the model picker. That is the right place, since the picker has the Effort slider, where he can set the level.